**Q: I script everything. Can I create the Google Cloud Storage bucket for EFS entirely through the Admin API and never open the Console?**

Not entirely. For customer-owned storage in Enterprise Frontier Safeguards (EFS, in beta), the Terraform file that creates the bucket comes from the Claude Console on both paths.

With the Admin API, the order is: register the bucket through the API, download the Terraform file from the Claude Console, apply it, then activate the bucket through the API. Registering only creates an External Storage, Anthropic's record of your bucket, and makes nothing in Google Cloud.

Working in the Claude Console alone, you download the Terraform file, apply it, and test the result.